**Q: I handle software purchasing for a small charity. Does Anthropic have reduced rates for us? I was assuming we'd get a cheaper Max plan.**

Reduced rates exist, but on different plans than the one you had in mind. Eligible nonprofit organizations can get discounted pricing on the Claude Team and Enterprise plans through Claude for Nonprofits. Max is a plan for individual consumers, and the individual plans (Pro, Max and Ultra) have no standard discounted pricing. Look at Team or Enterprise for your charity, and check whether it is eligible under Claude for Nonprofits.